The JWKS source on a federation issuer in Anthropic's Workload Identity Federation controls how Anthropic obtains the public keys for verifying JWT signatures. It has three modes. `discovery`, the default, suits any provider that serves `/.well-known/openid-configuration` at its issuer URL. `explicit_url` points Anthropic straight at a JWKS endpoint. `inline` has you upload the key set, for issuers that cannot be reached from the public internet.